An operations manager oversees twenty Claude Code agents and keeps a spreadsheet of which API key was copied to which agent. She asks what she would gain from putting a middleman between the agents and the services they call.

That middleman is the proxy pattern, the recommended credential approach for Claude Code and the Agent SDK. A proxy outside the agent's security boundary adds credentials to outgoing requests and forwards them. It brings four benefits. The agent never sees the actual credentials. The proxy can enforce an allowlist of permitted endpoints. It can also log all requests for auditing. Finally, credentials are stored in one secure location instead of being distributed to each agent, which replaces her twenty copies with a single store.